**Exact names in MCP toolset `configs` entries**

A `configs` entry in an MCP toolset applies to a tool only if it uses the tool's exact name from the AgentCore Gateway's tool list. This rule holds in Claude Managed Agents on Amazon Bedrock (beta), where gateways name tools `<target>___<tool>`. When the name differs, the tool follows the toolset's `default_config` (`defaultConfig` in Java and PHP, `DefaultConfig` in C# and Go). The mismatched entry still shows when you read the agent back, so its presence doesn't prove that it has any effect.